**Reacting when a message from a boss or client gets a star**

Following up on starred mail from key senders is one of the TypeScript listener examples in the email-agent demo (`anthropics/claude-agent-sdk-demos`). Once a star is added, the handler gets the `Email` together with a `ListenerContext`, the object used for notifications and email actions. It converts `email.from` to lowercase, ignores senders that include neither "boss" nor "client", and calls `context.notify` with `{ priority: "high" }` for the rest. That listener is `starred_follow_up`, and the event it uses is `email_starred`.

```typescript
export const config: ListenerConfig = {
  id: "starred_follow_up",
  name: "Follow Up on Starred Emails",
  enabled: true,
  event: "email_starred"
};
```